While prototyping shared browsing for a gym's membership site, a freelance developer hits two numbered errors. One appears when she starts another session in a browser that already has one running. The other appears when she supplies her own 12-character join code.

Both are session limits of the Zoom Cobrowse SDK, as listed by the `zoom-cobrowse-sdk` skill in the partner-built Zoom plugin (anthropics/knowledge-work-plugins). The SDK allows 1 active session per browser, and going past that produces error 1004, `SESSION_COUNT_LIMIT`. The PIN code, which the customer gives to the agent so the agent can connect, can be at most 10 characters long. A longer one produces error 1008, `SESSION_PIN_INVALID_FORMAT`.

She ends the running session with `session.end()` before starting another in that browser, and she shortens her PIN to 10 characters or fewer.